# How to forecast the effect of adding a Premium seat to a Claude Team plan

A new seat changes two numbers on a Claude Team plan, and they change at different times: the amount billed moves right away, while the team's monthly Claude API credits move at the next deposit.

1. **Expect a charge on the day of the change.** Adding a member, like upgrading a seat, is billed immediately. The charge is prorated, so it covers the remaining part of the billing period.

2. **Allow for tax separately.** If you consult the "Projected total" on your organization's Billing page, read it as an amount without taxes.

3. **Note your current API credit pool.** The Team plan includes monthly credits for the Claude API, gathered from all seats into one balance. A team holding three Standard seats and two Premium seats, for instance, gets $260 each month.

4. **Work out the next deposit from the new seat mix.** The pool is recalculated from the seats on the plan every time credits are deposited. For the team above, a third Premium seat lifts the credits to $360 in the next cycle.

5. **Apply the cap.** The pooled monthly balance tops out at $500, so a team already at that level should not forecast more credits from an extra seat.

In the example, the team pays a prorated amount on the day it adds the seat and sees its credits go from $260 to $360 one cycle later.